Four questions come before any charting code is written: where the data comes from, which chart type is wanted, what the chart is for, and who will see it. Once they are settled, the remaining work runs in order through fetching the data, choosing the chart type, generating the visualization, applying design best practices, and saving and presenting the result. Together these make up the six-step workflow of create-viz, the visualization skill in Anthropic's Data Analyst plugin from the knowledge-work-plugins GitHub repository.